**Q: Doesn't the employment-legal `policy-drafting` skill check every state's law on every topic, even something like a dress code?**

No, the check is conditional. In the jurisdictional scan, the second step of this skill from Anthropic's claude-for-legal repository, Claude goes through each state or country in the company's jurisdictional footprint (the places where it has employees) and asks whether that jurisdiction has a specific rule on the policy topic.

When the topic has no jurisdictional variance, the skill tells Claude to skip the step, and dress code is the example it gives. The scan is also bounded by the footprint, so it looks at the company's own states and countries rather than every state.